**Q: Claude Code found both `.config.json` and `.claude.json`. Which one is my real setup? I'd rather not dump their contents to the terminal.**

On platforms other than Windows, the "Two Claude Code config files exist" message supplies a check. Run it in your shell with the paths from your own message:

```bash
grep -c -E '"(hasCompletedOnboarding|mcpServers)"' "/home/you/.claude/.config.json" "/home/you/.claude.json"
```

It prints a count per file and nothing else from them. The higher count usually marks the file that is yours.

Windows gets no `grep` command; the message says `The one with hasCompletedOnboarding or mcpServers in it is usually yours.` Open both files there and see which contains either key. In both cases the hint is "usually", so move the other file aside rather than deleting it.